`permissions.disableBypassPermissionsMode`, set to `disable` in a Claude apps gateway policy, blocks Claude Code's `bypassPermissions` mode, which skips permission prompts, and also blocks the `--dangerously-skip-permissions` flag. A companion key, `allowManagedPermissionRulesOnly: true`, limits which permission rules from developers' user and project settings apply. The CLI enforces both.

```yaml
cli:
  permissions:
    disableBypassPermissionsMode: disable
  allowManagedPermissionRulesOnly: true
```